A legal aid nonprofit has a volunteer developer and a keyword search over court opinions on employment disputes. The search returns hundreds of hits, and staff attorneys spend days skimming them before they can think about how to argue a case.

Claude can speed up this kind of legal research. It quickly analyzes large volumes of case law, statutes and legal commentary. From that material, Claude can identify relevant precedents, extract key legal principles and summarize complex legal arguments. The developer can hand the opinions to Claude and ask for those three things. The research moves significantly faster, and the attorneys can put their attention on higher-level analysis and strategy development. Wanting to streamline and expedite legal research is one of the key indicators for using Claude for legal summarization.